**Q: As the admin of a third-party (3P) Claude Desktop deployment, how can I show everyone a notice inside the app, and get it to reappear when I have news?**

Use `organizationAnnouncement`, which Claude Desktop v5.1231.0 (2026-11-10) added for third-party deployments. It is a message from your organization, shown either as a card on the start screen or as a dialog, and each person can close it. To bring it back for people who closed it, change its `id`. If the announcement has no `id`, it shows again when you change its text. One warning on rollout: update all devices before you put `organizationAnnouncement` in a device profile.